An observability engineer, Kenji, collects logs from his team's Claude Code usage. He has two complaints: he struggles to tie a log event to a particular message or tell where a tool came from, and long content gets cut off at a size he did not choose.

Claude Code 2.1.214 addressed both in its OpenTelemetry output. It added three attributes to OpenTelemetry log events, for message-level correlation and tool provenance:

```
message.uuid
client_request_id
tool_source
```

It also added `CLAUDE_CODE_OTEL_CONTENT_MAX_LENGTH`, which configures the 60 KB truncation limit on OpenTelemetry content attributes.

On 2.1.214, Kenji can build his queries around the new attributes to correlate events at the level of single messages and trace a tool's origin. If 60 KB is the wrong cutoff for his logs, he changes it through `CLAUDE_CODE_OTEL_CONTENT_MAX_LENGTH`.